# Code review: making Opus the default Claude Code advisor

A developer who uses the Anthropic API wants every Claude Code session to have an advisor, the second model that Claude consults at key moments. The proposed change adds this to the settings file:

```json
{
  "advisorModel": "opus"
}
```

It also changes the launch script to:

```bash
claude --advisor opus
```

**Comment 1: the setting is correct.** `advisorModel` establishes a persistent default, and it can be written without opening a session.

**Comment 2: the flag isn't needed here.** Claude Code has three ways to set the advisor, each with its own scope. The `advisorModel` setting is the lasting default. The `--advisor` flag covers a single session at launch. The `/advisor` command sets or changes the advisor mid-session and saves the choice as the default. Since the goal is a default, keep the setting and save the flag for one-off sessions. Whichever method is used, the main model has to support the advisor.

**Comment 3: check the allowlist.** If the settings include an `availableModels` allowlist that leaves out this model, Claude Code won't invoke the saved advisor. The fix is to pick a permitted model with `/advisor`.

**Comment 4: plan for the deprecation.** The advisor is deprecated and turns off in January 2027. To continue past that point, set this variable and restart Claude Code, which must be v2.1.353 or later:

```bash
export CLAUDE_CODE_ENABLE_DEPRECATED_ADVISOR=1
```